When a Claude API request that uses web search fails on a model listed as supporting the tool, the organization's settings are a possible cause, because an administrator can disable web search. The same caution holds for code execution: organization settings can cause failure for either tool despite a supported result. The Models API value behind that listing tells only whether the model accepts the tool, and it comes from the `server_tools` capability.